**A teammate removed `org:billing_attribution` from our OAuth app yesterday while tidying up. Where in the Claude Console do I turn it on again?**

You can't. For a Linked billing app (beta) on Claude Platform, taking the deprecated `org:billing_attribution` scope off the **Permissions** tab is permanent, and it can't be added back. Since `auth.claude.com` refuses a pushed authorization request for a scope the app doesn't have with `invalid_scope`, update any code that still asks for it.

Move to `billing:attribution`. On the same tab, turn it on under **Billing**, along with **Offline access**. Confirm the app has a default workspace, then have customers who approved only the deprecated scope approve again with `billing:attribution offline_access` to get their own tokens.